**`"defer"` and non-streaming retries in Claude Code**

A `PreToolUse` hook's `"defer"` decision normally leaves a tool call pending so that the process running `claude -p` can collect input and resume the session later. That doesn't happen when Claude Code retries a response without streaming. In a non-streaming retry, Claude Code refuses every call the hook deferred and tells Claude to make each one again, so none stays pending. Before v2.1.349, those deferred calls went through the normal permission flow instead.